**Q: By what percentage do tokens drop when I move a task to a more capable Claude model? I need a figure for a spreadsheet.**

No fixed percentage exists. What has been measured is a direction: the stronger model tends to spend fewer tokens on the same task, so at lower effort it can win on cost as well as on score. The size of the saving varies.

The scope is limited too. The "stronger model at lower effort" pattern was observed at list prices on ordinary-sized tasks, and it depends on the benchmark. Fill that spreadsheet cell from your app's own eval: run the stronger tier at low effort and record its tokens, cost and score.